**Linked billing and the Message Batches API**

Linked billing is a beta feature of Claude Platform OAuth. It lets a customer pay for the Claude usage in your product through their own Claude organization, and you decide on each Claude API request whether you or the customer pays. The request field that carries this decision is `billing_policy`.

Message Batches are an exception to that per-request choice, because no request inside a batch can be charged to a linked customer. You have two correct ways to submit batch requests. One is to set `bill_to` to `self`, which states that your own organization pays. The other is to leave `billing_policy` out altogether. In both cases Anthropic bills the batch requests to you in the usual way.

If a request in a batch is marked for the customer anyway, the Claude API doesn't quietly move the charge to your account. It refuses that request. The result comes back as `errored` with an `invalid_request_error`, and neither your organization nor the customer's is charged for it.

The refusal is confined to the request that was marked. Everything else in the same batch runs as it normally would, so a wrongly marked request doesn't stop the work around it.

The choice between the two correct forms affects headers. Any request that sends `billing_policy` needs the beta header `user-profiles-billing-2026-10-01`, and requests that omit the field don't need that header.